`sip_trunk:master` is the Zoom classic OAuth scope for viewing and managing a sub account's SIP trunk information, per the Zoom plugin's oauth skill in anthropics/knowledge-work-plugins. It lists, assigns and deletes SIP trunks, and gets and assigns SIP trunk configuration. It assigns and lists SIP trunk numbers and can delete all numbers. Internal numbers can be added, listed, updated and deleted under it, and internal call-out countries can be added, listed and deleted.